**Q: Users keep asking why fast mode is off in our app. Does the Claude Agent SDK for TypeScript tell the host the reason?**

It does. Version 0.3.219 added `fast_mode_disabled_reason` to both result messages and init messages, so that SDK hosts can explain why fast mode is off.

Having the field in two places gives you two chances to read it. The init message lets you explain the situation up front, and result messages let you explain it when a result arrives. Base your explanation on `fast_mode_disabled_reason` instead of guessing at the cause. Messages from versions before 0.3.219 do not include the field.